`/code-review` is the Claude Code command that starts a local code review following REVIEW.md, the file of team review instructions at the root of a repository's default branch. A user runs it inside Claude Code:

```
/code-review
```

According to Anthropic's changelog entry of Nov 30, 2026, the command works on any plan that includes Claude Code, and the user needs Claude Code 2.1.333 or later.